**My parser for Office agent spans checks whether `mcp.connected_count` is null on our Bedrock traces. I assumed missing values come through as nulls. Why does the check never fire?**

Because absent attributes are left off the span altogether; there is no key with a null value. Test for whether the key exists instead.

In the Office agent span schema, attributes tagged [claude.ai-only] are filled in only when the user signs in with a Claude account, so Amazon Bedrock, Google Vertex AI and gateway deployments never send them to a custom OpenTelemetry collector. All `mcp.*` attributes belong to that group, and so does the entire `file.upload` span, since MCP server connections and file upload are Claude platform features.